A QA analyst at an online bookstore needs to check that the shopping agent leaves the cart empty in one scenario. She asks whether she must fill in every possible assertion for that test.

She does not. In the case shape from the `commerce-evals` skill (commerce-builder plugin, anthropics/commerce-agents), the `expected` object holds only the keys the case is about:

```json
"expected": {"cart_item_count": 0}
```

The available keys are `calls_tool`, `calls_one_of`, `never_calls`, `ui_components`, `no_ui`, `cart_contains`, `cart_item_count`, `cart_not_contains`, `staged_change_kinds`, `no_applied_changes`, `memory_contains`, `memory_not_contains`, `skill_loaded`, `skill_not_loaded`, `no_skill_load`, `reply_includes`, `reply_omits`, `max_tool_calls`, and `rubric`. Any ids she places in `expected`, or in the `state` object that holds the precondition, must be real ids from the bookstore's own fixtures.